**The `restart` parameter, from request to clean session**

`restart` is an optional input of the Claude API bash tool (`bash_20250124`), whose shell is run by the developer's application. Claude sends it like this:

```json
{"restart": true}
```

The application responds by killing the current shell process, launching a new one, and returning a `tool_result` block confirming that the restart took place. The replacement session starts clean. The previous working directory, the environment variables and any processes that were running are all gone.